**Claude Opus 4.6 and click precision with `computer_20251124`**

Claude Opus 4.6 supports computer use through the beta `computer_20251124` tool version, as do Claude Sonnet 4.6 and Claude Opus 4.7, but the three differ in how precisely they click. Claude Sonnet 4.6 is more mechanically precise than Claude Opus 4.6 and holds up better when screenshots need heavy downscaling. Claude Opus 4.7 narrows the gap, with click precision roughly comparable to Claude Sonnet 4.6. Its higher resolution limit also means that screenshots need less downscaling in the first place.